The **Instructions** section of a Claude Tag bundle holds guidance that should travel with the bundle's connectors. A bundle is a named set of connectors, repositories, domain entries, plugins, and instructions that Claude takes on wherever the bundle applies in Slack. Guidance tied to a particular place belongs elsewhere, in workspace or channel instructions.